# How to read a deployment's cron schedule with the Anthropic Terraform provider

The `anthropic_beta_deployments` data source in the Anthropic Terraform provider (public beta) lists Claude Managed Agents deployments, and each one has a `schedule` attribute. A null `schedule` means that the deployment is manual-only.

**Step 1: fetch the schedules.**

```hcl
data "anthropic_beta_deployments" "all" {}

output "schedules" {
  value = data.anthropic_beta_deployments.all.items[*].schedule
}
```

**Step 2: open the `cron` variant.** `items.schedule.cron` has four read-only attributes: `expression`, `timezone`, `last_run_at` and `upcoming_runs_at`.

**Step 3: split `expression` into five fields.** It is a 5-field POSIX cron expression in this order: minute, hour, day-of-month, month, day-of-week. In `"0 9 * * 1-5"`, the minute is 0, the hour is 9 and the day-of-week range is 1-5, which gives weekdays at 9am. Day-of-week runs from 0 to 7, and Sunday can be written as either 0 or 7.

**Step 4: check `timezone`.** The value is an IANA timezone identifier, for example "America/Los_Angeles" or "UTC".

**Step 5: keep the syntax limits in mind.** Extended cron syntax is not supported. That rules out a seconds field, a year field and the special characters L, W, # and ?. Predefined shortcuts such as @daily are not supported either, so a schedule is always spelled out in the five standard fields.